**Q: I want to add a credential to one of our Claude Tag bundles and then see which credentials that bundle has. Which Rust calls do that?**

Use `credentials()` on the bundles resource. In the Anthropic Rust SDK, the beta resource `client.beta().organization().claude_tag().bundles().credentials()` provides `create(CredentialCreateParams)`, a `POST` that returns `BetaClaudeTagBundleCredential`, and `list(CredentialListParams)`, a `GET` that returns `Page<BetaClaudeTagBundleCredential>`. The two share one endpoint, `/v1/organizations/claude_tag/bundles/{bundle_id}/credentials`, and differ in the HTTP verb and in returning one credential versus a page of them.

```rust
// params: CredentialCreateParams
client.beta().organization().claude_tag().bundles().credentials().create(params).await
```

```rust
// params: CredentialListParams
client.beta().organization().claude_tag().bundles().credentials().list(params).await
```